**A new thread started in my Cowork project without my say-so**

*One thread finished its report, and then another began by itself. I thought Claude always checks with me before moving on?*

Not in this setup. Where an organization deploys Claude Desktop with its own model provider and has turned on the project coordinator, Claude in the project's chat can go on by itself after a thread's report. It can start the next thread or write to one that already exists, and it doesn't ask you first unless your organization has turned off Auto mode.

Approvals inside the threads are a separate matter. Each thread still asks you about its own steps as its permission mode says.